`ProcessShareFrame` is the placeholder function in which the Zoom plugin's Video SDK screen-share guide puts the app's own logic for handling raw share frames. These frames reach it through the raw data pipe, the channel that delivers shared-screen frames to the app. According to the guide, the function runs on the SDK thread, and for that reason its code must not block.

```cpp
static void ProcessShareFrame(YUVRawDataI420* frame) {
    // Your frame processing logic
    // Note: This runs on SDK thread - don't block!
}
```